`stream=True` is the argument that turns on basic streaming for a `messages.create` call in the Claude Python SDK. With it, the call returns an object that can be looped over, and each pass through the loop yields one stream event. In the example, `client` is the SDK client, `model` holds the model name and `messages` is the conversation list.

```python
stream = client.messages.create(
    model=model,
    max_tokens=1000,
    messages=messages,
    stream=True
)

for event in stream:
    print(event)
```